Bringing AI into coding interviews is something one company did early, perhaps ahead of Anthropic itself, by Boris Cherny's recollection. His words to Andy Fang were, "famously you started using AI in coding interviews pretty early, I think, before even we did." Cherny created Claude Code at Anthropic and hosts the Office Hours series; Fang is co-founder and CTO of the company in question, DoorDash.